**Can I undo a project upgrade? I'd like my old claude.ai project back with the new files in it.**

You can get the old project back, but without the additions. When you upgrade a classic project (the kind in claude.ai chat and Cowork, with no threads) to the new Projects in public beta, the original is archived. Open the original's page and click **Restore** to bring it back.

Restoring isn't a merge or a rollback of the upgrade. The new project, where Claude coordinates threads, stays in place, and whatever you added to it isn't copied back to the original. A file you added to the new project after upgrading won't appear in the restored classic one.